**Reranking in retrieval augmented generation**

Retrieval augmented generation (RAG) lets Claude answer from a knowledge base by first retrieving the relevant chunks of text. Reranking is a way to make that retrieval more precise, and the Claude Cookbook guide "Enhancing RAG with contextual retrieval" (September 13, 2024) describes it as an approach in two stages.

The first stage is broad retrieval. The system deliberately collects more candidates than it will use, for instance 100 chunks. The second stage is precise selection: a specialized reranking model assigns a score to each candidate, and only the top-k most relevant chunks are kept.

Splitting the work this way matches each tool to its strength. Embeddings and BM25, the usual first-pass methods, are built for speed over millions of documents. A reranking model is slower but more accurate, and because it sees only a small candidate set it can afford a deeper analysis of each item. The result is a trade between speed and accuracy that works well in practice.

What the reranker reads also matters. In contextual retrieval, every chunk has a generated description that situates it within its document. The guide hands the reranking model both the original chunk text and that description, joined into one string per candidate, so the model has rich information for judging relevance. In Python, where `semantic_results` holds the first-stage candidates:

```python
documents = [
    f"{res['metadata']['original_content']}\n\nContext: {res['metadata']['contextualized_content']}"
    for res in semantic_results
]
```

The reranking model used in the guide's example is Cohere's `rerank-english-v3.0`.